The Pitch Agent and the Meeting Prep Agent make up the coverage and advisory group in Claude for Financial Services, Anthropic's `anthropics/financial-services` repository. The Pitch Agent works end to end, going from comps (comparable companies), precedents and an LBO (leveraged buyout) analysis to a branded pitch deck. The Meeting Prep Agent produces a briefing pack before every client meeting.